On a whiteboard, the architect of a home-inspection report tool draws a single box for all customer traffic. Then a colleague asks what happens when a new inspection firm can't get the same safeguards setup as the others.

A company that offers Enterprise Frontier Safeguards (EFS) on Claude Platform may need two boxes. The first is a workspace with EFS on. Turning on EFS turns off Anthropic Human Review, an Anthropic team's review of what safety monitoring finds. The second is a separate workspace with EFS off and Human Review on, for customers who aren't eligible for EFS.

The second workspace is optional, and the company can leave it out as long as every customer is eligible. Timing is the firm rule: it must be created before the first ineligible firm is served.